On pub-quiz nights, a host taps a button and a Claude-based app rules on whether a team's disputed answer counts. The room won't wait, and the host has told the developer that a ruling must arrive in under 10 seconds. The developer's tests grade only whether rulings are correct, so a more careful but slower prompt looks like pure progress.

That limit is a hard product ceiling, and `/claude-api build-eval` asks about it when side-channel metrics are chosen. Those are the per-case measurements logged next to output quality: latency, cost, output length, tool-call count and others. The question put to the app's owner is which of them matter for the flow and whether any has a hard ceiling, such as "must answer in under 10 s".

Here the developer names the ceiling and picks latency, which becomes a `perf_fields` entry in `_state.json` and a column in the report.